**Q: I always end my prompts with format rules, like "reply with just the number." Any reason to change that habit for Claude Sonnet 5.6?**

Yes, for number-only questions. When you ask Claude Sonnet 5.6 for nothing but a number, place the instruction ahead of the question, within the user message. With the order reversed, Claude Sonnet 5.6 might miscalculate.

A user message for the Claude API in the recommended order looks like this:

```json
{
  "role": "user",
  "content": [
    { "type": "text", "text": "Reply with only the number." },
    { "type": "text", "text": "A job runs 17 batches of 243 rows. How many rows is that?" }
  ]
}
```

This guidance concerns Claude Sonnet 5.6 and questions whose entire answer is a number.